Dele teaches an evening programming course and plans to give each exercise its own remote machine. At the end of term he will want to see which machines he has and get rid of the ones he no longer needs. He asks which tools would cover that whole life cycle when working through Claude.

The Sprites plugin in the Claude marketplace works with Sprites, which its listing describes as hardware-isolated execution environments for arbitrary code, each a persistent Linux computer. Its MCP server provides three tools for the sprites themselves:

```
create_sprite
destroy_sprite
list_sprites
```

By their names, these match Dele's three needs: `create_sprite` for a new machine per exercise, `list_sprites` for the end-of-term inventory, and `destroy_sprite` for removing the ones that are finished.